How can a leader approve growing a team while keeping checkpoints along the way? An engineering director asking this finds one pattern in `hiring_decision.md`, a sample report from the Claude Agent SDK chief of staff agent example in anthropics/claude-cookbooks, written with sample data for made-up TechStart Inc. Its final recommendation is to proceed with a staggered approach and milestone gates, meaning conditions attached to each hire. Must-have conditions include July and August 2024 growth above 12% month over month and a minimum $8M cash balance. The four-phase timeline begins with preparation (weeks 1-2), then one hire per phase, gated on 15% month-over-month revenue growth continuing, Engineer #1 being fully productive, and revenue exceeding $550K/month. Success metrics come in two sets: financial ones reviewed monthly, such as runway above 15 months, and engineering ones reviewed bi-weekly, such as 4+ major features per quarter.